A property-management firm exposes its maintenance tickets to an agent through an MCP server it operates. The developer finds a yes-or-no option about MCP servers in the network settings and wonders whether to turn it on or name the server individually.

Naming it is recommended. In Claude Managed Agents (beta), `allow_mcp_servers` (Java `allowMcpServers`, PHP `allowMCPServers`, C# `AllowMcpServers`, Go `AllowMCPServers`) is off by default. It opens no host to sandbox code, because Managed Agents connects to MCP servers from Anthropic's servers. The developer leaves it off and lists the server's host, here in Python:

```python
environment = client.beta.environments.create(
    name="maintenance-agent",
    config={
        "type": "cloud",
        "networking": {
            "type": "limited",
            "allowed_hosts": ["mcp.example.com"],
        },
    },
)
```

Only MCP servers the firm operates or trusts belong in `allowed_hosts`, since each listed host is also open to code in the sandbox.